A data engineer at a bakery franchise is defining a warehouse table for records of where Claude's access is attached in Slack, and she wants the columns right before the first load.

The records are Bundle targets from the Claude Tag API (beta, Claude Enterprise organizations only). A Bundle is a named set of access, such as connectors and repositories, and a target is one attachment to a channel or workspace. The response is a paginated list:

```json
{
  "data": [
    {
      "type": "slack_channel",
      "id": "btgt_011CZkZpBv9yQd6wKhAr8MnU1CZkZwPd5fSj8tMxUr3ZcH",
      "slack_channel_id": "slch_011CZkZmRt4vNq8sHbYw2KdX",
      "created_at": "2026-10-19T16:21:44Z"
    }
  ],
  "next_page": null
}
```

Items sit in `data`, alongside a `next_page` field. Every item carries `type`, an `id` beginning with `btgt_`, and `created_at`. The `type` is `slack_channel` or `slack_workspace`, and the item holds either `slack_channel_id` or `slack_workspace_id`, so her table must handle both.